**Q: We submitted a new customer for onboarding and haven't heard back yet. Could I save time by setting up their EFS bucket in parallel?**

Wait for the approval. Two things must be true before you set up a customer's own bucket for Enterprise Frontier Safeguards (EFS) on Claude Platform: you have onboarded the customer, and Anthropic has approved the customer's user profile. Onboarding by itself isn't enough. The user profile is also the value that you set when you connect the bucket, either by selecting it in the Claude Console or by passing it as `user_profile_id` in the Admin API, and it can't be added later. Start the bucket setup once Anthropic has approved the profile.